**What permissions does the SSO role for Claude Desktop need?**

The "role" is an IAM Identity Center permission set. In Claude Desktop on 3P (third-party inference), `inferenceBedrockSsoRoleName` (**AWS SSO role name**, a string, since 1.6259.0) names the permission set that lets users run Claude in the account given by `inferenceBedrockSsoAccountId`. What it must grant depends on the platform:

- **Bedrock:** `bedrock:InvokeModel*`
- **Claude Platform on AWS:** `aws-external-anthropic:CreateInference`, `sts:GetWebIdentityToken` and `sts:TagGetWebIdentityToken`

None of this applies when the provider is Bedrock Mantle. Mantle ignores `inferenceBedrockSsoRoleName` along with the other SSO keys and authenticates with a bearer token.